The Clinical Trial Protocol skill in anthropics/healthcare has three requirements. It needs the Python packages `scipy` and `numpy` for sample size calculations. It needs the ClinicalTrials.gov MCP server to search for similar trials. It also needs WebSearch, which it uses to find FDA guidance documents. The skill's `SKILL.md` file holds the complete installation and usage instructions.